**Zoom RTMS: Signaling and Media Connections Compared**

A Zoom RTMS integration holds a signaling WebSocket for authentication and stream control, plus at least one media WebSocket for audio, video, transcript, chat and screen share data. The partner-built Zoom plugin in anthropics/knowledge-work-plugins, in its guide to RTMS connection architecture, gives the two connections the same obligations but slightly different time limits.

| Property | Signaling connection | Media connection |
|---|---|---|
| Handshake signature | HMAC-SHA256 required | HMAC-SHA256 required |
| Heartbeat reply | Required | Required |
| Heartbeat timeout | About 60 seconds without a response | About 65 seconds without a response |
| Reconnection window | 60 seconds | 65 seconds |

**What they share.** Neither handshake is exempt from signing: both need an HMAC-SHA256 signature. After that, both sockets take part in the heartbeat protocol, an exchange that keeps the connection alive. The server sends a Keep Alive Request, marked `msg_type: 12`, and the client has to answer at once with a Keep Alive Response, `msg_type: 13`, returning the timestamp it was sent. The guide marks this rule as critical, because a client that does not respond has its connection closed.

**Where they differ.** Media gets roughly five more seconds than signaling. Signaling times out after about 60 seconds with no heartbeat response and media after about 65; the guide states these heartbeat figures as approximate. The reconnection windows use matching numbers, with 60 seconds for signaling and 65 seconds for media.